**Key-level scope for Claude CMEK permissions in Azure Key Vault**

Anthropic's permission for customer-managed encryption keys (CMEK) belongs on a single key, so the scope path ends in `/keys/<your-key-name>`. Build that path from the vault's `id`, then pass it along with the service principal's `id`, which came from the step that created `anthropic-cmek-client-us` in your tenant:

```bash
VAULT_ID=$(az keyvault show --name <your-vault-name> --query id -o tsv)

az role assignment create \
  --role "Key Vault Crypto Service Encryption User" \
  --assignee-object-id <sp-object-id> \
  --assignee-principal-type ServicePrincipal \
  --scope "${VAULT_ID}/keys/<your-key-name>"
```

The role granted here, which lets Anthropic read the key's metadata and wrap and unwrap other keys with it, is Key Vault Crypto Service Encryption User.